Claude for Microsoft 365 carries context across the suite, according to Anthropic's guide "Claude for the financial industry." An analyst can update a financial model built in Excel, have it explained with cell-level citations, and turn it into a slide without leaving the app. Because context carries over, the same Excel model can also become a client email, and the analyst does not have to rebuild anything.